An owner who closes the month without seeing uncoded spending closes on a number that is wrong. To prevent that, Claude retrieves outstanding card transactions and unsubmitted expenses and lists whatever is uncoded as an open item in the close packet, so that it does not disappear. Under the month-end-prep skill of Anthropic's Small Business plugin, the card spend and expense detail for this check come from Ramp and Expensify.